A freelance web developer in Japan saw in March 2026 that Anthropic's conference was coming to her country. She wanted to be in the room and assumed a seat would go to whoever clicked fastest.

Seats were allocated differently for Code with Claude 2026, Anthropic's developer conference. Anthropic said in-person space was limited across all three cities: San Francisco, London and Tokyo. Applications opened on March 18, 2026, the day of the announcement. Attendees were to be selected by random drawing, which meant that an application put her in the draw without guaranteeing a place. Applicants were to be notified in early April. Her steps were to apply for an in-person seat for the Tokyo event on June 10, 2026, and then wait for the April notification to learn whether she had been drawn.